**The Cowork in the cloud switch**

**Cowork in the cloud** is a separate switch for Cowork sessions that run remotely, on Anthropic's infrastructure. It appears in **Organization settings > Cowork** for Claude Team and Enterprise organizations where **Chat** and **Cowork** are separate options. Team plans have it on by default, and an owner can turn it off at any time. Enterprise plans have it off by default. For organizations that have enabled HIPAA, the article Unified Claude Coverage for HIPAA customers says whether it is available.